First, late, running and final are the four labels that async tools on the Messages API apply to `tool_result` blocks, and they form two independent pairs. First versus late describes timing: the `user` message right after the call, or any message after that. Running versus final describes the effect: `status: "running"` leaves the call open, and any other result ends it. A test outcome delivered 4 minutes after a running result is both late and final. Claude Opus 4.8 and newer models support async tools, and the feature has no beta header of its own.